Four different models from competing providers were run in one company's evaluation, and Claude came in at close to 94% accuracy, according to technical leader Setareh Lotfi. Accuracy and contextual understanding decided the outcome, and the company chose Claude in Amazon Bedrock for its workforce data platform. Lotfi's account appears in Anthropic's customer case study of Aura Intelligence.